8am MyCase is the Claude marketplace plugin for MyCase, 8am's legal practice management software. Its tool list includes these case-related creation tools: `create_case`, `create_case_document`, `create_case_note`, `create_case_stage`, `create_case_status_update` and `create_case_subfolder`. According to the listing, Claude's ability to add and update records in MyCase comes with the Advanced MyCase plan.